Data from Google Ads, Google Analytics 4, YouTube, Search Console and Google Business Profile can be analyzed in Claude, Cowork and Claude Code, and so can data from Instagram, Meta Ads (Facebook Ads), Facebook Pages and TikTok. These nine advertising, analytics and social sources are the first ones named in the listing of a Claude marketplace plugin called Windsor.ai Ads and Marketing Data, which reaches them through Windsor.ai.